**Q: My understanding is that the GPL v3.0 stops me from charging royalties for the rights it grants, and also from suing over patents in the program. Do I have both parts right?**

Both are right. Section 10 of the GNU General Public License v3.0, which anthropics/skills reproduces in THIRD_PARTY_NOTICES.md for FFmpeg 7.0.2, forbids imposing any further restrictions on the exercise of the rights granted or affirmed under the License. It gives two examples. You may not impose a license fee, royalty or other charge for exercising those rights. You also may not initiate litigation, including a cross-claim or counterclaim in a lawsuit, alleging that any patent claim is infringed by making, using, selling, offering for sale or importing the Program or any portion of it.